Each Monday an agent at a bike-share operator has to read a week of trip logs and produce a station report. The developer's workaround is to paste rows into the opening message and copy the report out of the reply by hand.

Because the agent runs on Managed Agents, the Files API can carry the data both ways. The developer uploads the log and mounts it as a session resource in the session's sandbox, where it appears read-only under `/mnt/session/uploads`. The agent writes its report to `/mnt/session/outputs/`, and files written there can be downloaded with the Files API.

This pairing of the Files API with Managed Agents is available on all models on three platforms: the Claude API, Claude Platform on AWS, and Claude Models on Google Cloud (Anthropic managed). Microsoft Foundry (hosted on Anthropic) lists the Files API for the Messages API only.